Priya runs engineering for a small furniture retailer. She has just had her store's chatbot compared with a reference design, and she is now looking at a table of differences. She wants only three of them fixed and wonders which part of the process makes the changes.

In the commerce-builder Claude Code plugin, from the GitHub repository anthropics/commerce-agents, that work is Step 4 of the `/review-commerce-agent` command, titled "Convert a row". Steps 1 to 3 map the existing shopping or merchant agent, write a decision record, and produce the conversion table, which has one line for each area mapped, such as Tools, Writes, or Sessions. The command presents the table, stops, and asks which rows to convert. A review alone ends there. Step 4 then converts the rows that the user picked, so Priya names her three and those are the ones converted.